While reviewing usage reports from October 2026, an operations manager at an engineering firm notices that one long-running conversation kept registering day after day, even when nobody recalls Claude running any code in it.

The old session-counting rule of the Claude Enterprise Analytics API fits that pattern. Under it, a chat counted as a session after it moved into a Cowork cloud sandbox, where Claude runs code, and this included later days. The move into the sandbox was the trigger.

Anthropic announced the replacement on Nov 20, 2026, with a gradual rollout. Under the new rule, a chat in Chat and Cowork unified counts from the first time each UTC day that Claude successfully runs a Bash command or creates or edits a file in it, until that day ends. The manager's October figures predate the announcement, and earlier activity isn't recounted.